The card behind a wedding planner's seating-chart assistant expires at the end of the month. Her contractor, who built the assistant on the Claude API, remembers buying credits once but cannot recall where the card details live, and he has started drafting an email to ask.

He can look in the place where he made that purchase. Payment methods for the Claude API are managed on the Billing page of the Claude Console, at `platform.claude.com/spending/billing`, and the same page sells credits. One visit therefore covers both jobs: updating how the account pays and topping up credits, with a minimum purchase of $5 USD.

For a standard account like this one, major credit cards are accepted. Enterprise customers have the further option of arranging invoicing and other payment methods.